**A Help Conversation About Claude's New Look**

Marco has a Max plan and the new look, the beta layout for Claude on the web and Claude Desktop that is rolling out gradually on Free, Pro, Max, and Ultra plans and isn't offered on Team or Enterprise. He asks his sister Elena for help.

**Marco:** I signed in on my new laptop to delete a pile of chats, and Claude has the old layout.

**Elena:** That can happen on a new device, or on the first load after signing in. Reload the page, then open a new chat. Shared artifact links open with the old look too.

**Marco:** That worked. How do I delete several chats together?

**Elena:** Open Library in the sidebar and go to Type > Chats. Then click the filter icon and choose Select.

**Marco:** My iPad app now shows my pins as well, but my pinned connector app is missing.

**Elena:** With the new look, the side menu in Claude for iOS may show your pins and sections, meaning your own sidebar headings, in the same order. It takes iOS 26 or later plus the latest app version, and it's a gradual rollout. Pinned connector apps don't appear there. If you unpin an older project, you may have to unpin it on the web too.

**Marco:** What if I want the old layout again?

**Elena:** On your computer, click your initials or name in the lower left corner, select "Back to the old look," and click "Switch back." Chats and pins stay. On some plans, sections are hidden until you return to the new look.